Figma Sites is one of two Figma products into which Claude was integrated to turn ideas into code-backed software; Figma Make is the other. In Figma Sites, a designer adds interactivity to an existing website design by selecting elements and typing a natural language prompt, such as "add a hover effect that tilts when my mouse is over it." Anthropic's case study says Claude generates the code while preserving the details of the original design.